A startup sells a support chatbot to hotel chains and runs it on Claude Platform on AWS. Every chain has its own backend worker, and the founders want the worker for one chain to be unable to reach another chain's resources, even if a bug mixes up the configuration.

One workspace per customer, combined with AWS identity and access management (IAM), fits this. A workspace separates API usage within an organization, and its ID starts with `wrkspc_`. Each request names its workspace in a header:

```
anthropic-workspace-id: wrkspc_01JwQvzr7rXLA5AGx3HKfFUJ
```

IAM policies that name the workspace's Amazon Resource Name (ARN) grant or deny access to that workspace. The startup writes a policy for each worker's IAM principal that names one chain's workspace ARN, which limits that principal to a single customer's workspace.